A fitness-coaching startup is moving to a new monitoring vendor. Its infrastructure engineer keeps every setting in scripts, and she wants the move scripted too: point Claude trace data at the new vendor, confirm that it works, then remove the old target.

The telemetry destinations API on Claude Platform covers each step. A telemetry destination is where OpenTelemetry API tracing delivers trace data. The API has create, list, update, delete and test requests for destinations and their workspaces. Her script can list what exists today, create a destination for the new vendor, send a test request, and delete the old destination afterward. An update request handles later changes.

Every request field and the response fields are in the reference, which sits under the beta path of the API docs: `https://platform.claude.com/docs/en/api/beta/organization/telemetry_destinations.md`.